Giving every Claude Managed Agents session its own new container in a self-hosted environment involves two pieces. Inside the container, the entrypoint is either the SDK worker, when memory stores are required, or otherwise this `ant` CLI command:

```sh
ant beta:worker run --workdir <dir>
```

Outside, a poller has to invoke your container-launching script whenever a work item arrives. The CLI's beta poller does so through its `--on-work` flag:

```sh
ant beta:worker poll --on-work <script>
```